The Wix plugin for Claude includes two resources for developers working on Wix apps. One is what its Claude marketplace listing calls "deep knowledge" of the Wix Design System (WDS), a component library used for building admin interfaces. The other is reference-driven API discovery for Wix SDKs, the software development kits for Wix. Both are included in the plugin alongside its development skills.